From $0.65 to $0.73 USD: that is how far the mean cost of a 5-issue session with 45-minute pauses moved on Claude Fable 5.2 once Anthropic included two troubled sessions, which left it $0.20 USD over the 1-hour prompt cache. In those sessions the 5-minute cache expired and the prefix was written anew. The test client had a 30-second wait and no retry, and it abandoned 3 of its 886 `max_tokens: 0` cache-refreshing calls. The cause of each expiry was a lost keep-alive request.